The Claude Console, at platform.claude.com, shows usage, cost, and workspaces to customers of Claude Platform on AWS, the Anthropic-operated Claude service accessed through an AWS account. These customers sign in to the Claude Console through the AWS Console. Quota visibility and usage analytics are also among the things the Claude Console offers them.